**Wrapping a native C++ library for C#, Zoom or not**

Developers who need to call some native C++ library from a C# app can reuse patterns that were published inside Zoom material, even when the library has nothing to do with Zoom. The patterns, which include a basic wrapper structure and opaque `void*` pointers, are stated to hold for any native C++ library. They appear under the heading "C++/CLI Wrapper Patterns (For .NET Integration)" in the UI Integration Guide for Zoom Video SDK Windows, which ships in the Zoom plugin of Anthropic's knowledge-work-plugins repository.